**What counts as "failed" for `external_key.failed`? Any KMS trouble at all?**

Only a real refusal counts. With organization webhooks (beta, Claude API), Anthropic sends `external_key.failed` when your key management service (KMS) keeps refusing Anthropic's use of one of your customer-managed encryption keys. Typical causes are someone disabling the key or removing Anthropic's access to it.

A KMS that has an outage or times out isn't refusing anything, so in that situation you might get neither `external_key.failed` nor `external_key.recovered`. Cover that gap by also alerting on the Messages API's `cmek_key` errors, including `cmek_key_unreachable`, which means Anthropic can't reach your KMS.

You also can't produce the event artificially, because no test event exists for encryption keys.